**Architecture decision record: multiagent structure for a dependency upgrade assistant**

*Status:* accepted. *Platform:* Claude Managed Agents on the Claude API (beta, header `managed-agents-2026-04-01`), `multiagent` type `multiagent_20261001`. Amazon Bedrock offers neither this type nor advisor models.

*Context.* An upgrade touches source files, changelogs and documentation. Multiagent coordination suits this shape of problem: complex work across varied surfaces, or several well-scoped tasks that serve one goal. We mapped each part of the job to a delegation pattern.

*Decision 1: parallelization for file analysis.* Files can be examined independently and simultaneously, after which the lead agent synthesizes the findings. These helpers need nothing beyond the lead's setup, so inline agents will do. An inline agent is never saved and runs with the model, tools, MCP servers and skills of the session's agent.

*Decision 2: specialization for security.* Loading every capability into one agent was rejected in favor of a domain-focused security agent. Because it needs its own model, system prompt, tools, MCP servers and skills, we create it first and list it as a predefined agent. The lead will delegate to it directly, and dynamic workflows (background programs that run many agents) will use it as well. It therefore goes into both `subagents.predefined_agents` and `workflows.predefined_agents`. Those lists are independent, though they share entry forms and rules.

*Decision 3: escalation for hard calls.* A few breaking changes call for a more capable model. We enable an advisor, which the session's primary thread (the session-level event stream where the lead works) can consult mid-turn:

```json
"advisor": {"type": "enabled", "model": "<model id>"}
```

This line is a setting of its own within `multiagent`. It is not an entry in either `predefined_agents` list.

*Consequence.* Any specialist added later for both routes must be written into two lists.